At a small software agency, the team lead hears different wishes each week. A designer wants to try out card styles, an analyst wants help with queries, and a developer wants a picture of how the code fits together. She asks whether one tool has starting points for such varied jobs.

The Playground plugin, listed in the Claude marketplace, generates interactive single-file HTML explorers called playgrounds, and it offers six built-in templates to choose from: Design Playground, Data Explorer, Concept Map, Document Critique, Diff Review and Code Map.

Her designer's request fits Design Playground, the analyst's fits Data Explorer, and the developer's fits Code Map. The other three cover knowledge mapping and educational tools (Concept Map), approve/reject review workflows (Document Critique) and line-by-line code review (Diff Review). Each person invokes the skill with `/playground` followed by what they want to explore.